A program coordinator at a cybersecurity firm is building a launch tracker and wants one row per obligation. Her firm's constrained product, a Constrained Offering in Anthropic's terms, is approved through the Cyber Verification Program (CVP) at the Specialized Access tier.

The access tier summary in the Anthropic Cyber Defender Program Requirements (version 1.0, effective November 16, 2026) gives her seven rows for that tier:

1. Customer data kept separate
2. Vulnerability management
3. Misuse logging and monitoring
4. A fallback if model access is suspended
5. A pen test before general availability
6. A written threat model
7. A formal review for productizing with Specialized Access capability, plus any added requirements that Anthropic sends in writing

The table is only a summary, and the full requirements still apply. Her tracker therefore also needs the details behind each row, such as retaining misuse logs for at least 90 days.